**Do I need a second client instance for one call with different fetch settings?**

*My understanding is that `fetchOptions` is fixed when the Anthropic TypeScript client is constructed.*

One client is enough. `fetchOptions`, the object that carries custom `RequestInit` options to `fetch`, can be provided when you create the client and also when you make a request. If both are present, the request-specific options override the client options.

```typescript
const client = new Anthropic({
  fetchOptions: {
    // options for the client
  }
});

const message = await client.messages.create(
  {
    max_tokens: 1024,
    messages: [{ role: "user", content: "Hello, Claude" }],
    model: "claude-opus-5-6"
  },
  {
    fetchOptions: {
      // options for this request, which take precedence
    }
  }
);
```

In neither place do you have to override the `fetch` function itself.